An ID beginning with `user_`, a `type` of `"user"`, a `role` of `"admin"` and a timestamp in `added_at` mark the sample record of an organization member in the Claude API:

```json
{
  "id": "user_01WxYzAbCdEfGhJkMnPqRsTu",
  "added_at": "2024-10-30T23:58:27.427722Z",
  "email": "user@example.com",
  "name": "Jane Doe",
  "role": "admin",
  "type": "user"
}
```

This body is the example response for Get User, the endpoint at `GET /v1/organizations/users/{user_id}` that fetches a member by user ID.